**Testing AI fabrication in a domain you know**

Seeing AI fabrication firsthand requires a subject where the learner is the expert and can catch errors. For that reason, one Claude Academy exercise starts by having the learner choose such a domain and record five precise facts that can be confirmed independently, for instance a URL, a direct quote, a statistic, a product specification, a publication date or someone's job title. This exercise belongs to the Next Token Prediction lesson and is called the Verification Test.